# Background task notifications in the TypeScript Agent SDK

An app built on the TypeScript Agent SDK (`@anthropic-ai/claude-agent-sdk`) reads a stream of messages from Claude Code. Some work in a session runs in the background: Bash commands started with `run_in_background`, Monitor watches, and background subagents. When one of these tasks ends, the stream carries an `SDKTaskNotificationMessage`, identified by `type: "system"` and `subtype: "task_notification"`. Its `status` reports how the task ended: `"completed"`, `"failed"` or `"stopped"`.

Besides `type` and `subtype`, six fields are present on every notification: `task_id`, `status`, `output_file`, `summary`, `uuid` and `session_id`. The rest are optional: `run_id`, `tool_use_id`, `reason`, `task_type`, `ambient`, `duration_ms`, `resource_links` and `usage`. When `usage` appears, it is an object holding `total_tokens`, `tool_uses` and `duration_ms`.

The name `duration_ms` therefore occurs in two places. The run time of a shell command is the top-level field, outside `usage`. That field needs Agent SDK v0.3.334 or later, and Claude Code leaves it off when it couldn't time the command, for example when the command failed to start.

```typescript
import { query } from "@anthropic-ai/claude-agent-sdk";

for await (const message of query({ prompt: "Run the test suite in the background" })) {
  if (message.type === "system" && message.subtype === "task_notification") {
    console.log(message.task_id, message.status, message.summary);
    console.log(message.duration_ms ?? "not timed");
  }
}
```

The same message type serves long MCP tool calls. If Claude Code moves such a call to the background, the `tool_result` block for the call contains a placeholder and nothing more. The actual result comes later in a task notification, and `tool_use_id` links that notification to the call that produced it.